A script can only unpack data whose shape its author was told about. For the result below, the tool description should state that the output is a JSON array of objects with a string `customer_id` and a numeric `revenue`.

```json
{
  "role": "user",
  "content": [
    {
      "type": "tool_result",
      "tool_use_id": "toolu_01",
      "content": "[{\"customer_id\": \"C1\", \"revenue\": 45000}]"
    }
  ]
}
```

Clear format documentation, paired with a string that can be deserialized, is the fix for results that aren't parsed correctly in the Claude API's programmatic tool calling, where Claude's code calls tools (code execution tool `code_execution_20260120` or later).